**Debugging an agent whose replayed reasoning goes missing**

Two questions come up when an agent replays thinking blocks: which blocks did the API drop, and what should happen to a block whose preceding content was edited? The response field `input_transformations` answers the first by reporting dropped blocks. For the second, `prefix_mismatch_behavior` lets you pick rejection or dropping for blocks that fail the check, made on Claude Fable 5.1, that nothing ahead of them changed. Both are beta and come with a single header, `thinking-binding-controls-2026-08-01`, covered in the September 1, 2026 release notes.